An attach request for customer-owned storage (External Storage, Enterprise Frontier Safeguards beta) isn't partly applied when a check fails on the bucket meant for transcripts. The Admin API answers with a 400, and any `safeguards_storage` sent alongside stays unattached. Most failed checks are solved by following their `message` and resending, with `transcripts_support` and `already_registered` as the exceptions handled differently. An error stating that storage can't yet be attached for transcripts calls for your Anthropic account team. All of this describes a refusal of the bucket given in `transcripts_storage`.